**Q: My Compliance API job logs two slightly different "no project" messages. Are these two separate errors?**

They describe the same condition: the project ID does not exist or the project has been deleted. Both arrive as HTTP 404 with `error.type` set to `not_found_error`, and the wording depends on which endpoint you called. The project detail, attachments, and collaborators endpoints send:

```text
No project is found with the provided id.
```

A call to `DELETE /v1/compliance/apps/projects/{project_id}` sends:

```text
No project found with provided id, or it has already been deleted.
```

Write your handler against the 404 status and the `not_found_error` type, since those are part of the API contract and message strings might be reworded over time.